In a pull request for a laundromat chain's machine-status assistant, a small wrapper module has three functions: one defines the agent, one sets up its environment, and one opens a session. The author put a comment about data handling above the third function only, reasoning that conversations happen there. The reviewer asks if the other two calls are treated differently.

They are treated alike. For Claude Managed Agents, the data handling rules name three applicable endpoints:

- `/v1/agents`
- `/v1/sessions`
- `/v1/environments`

All three are not eligible for HIPAA, and all three are not eligible for zero data retention (ZDR), except for self-hosted Managed Agents under Legacy ZDR. The comment therefore belongs at the top of the module. Managed Agents is in beta on the Claude API and Claude Platform on AWS, and it requires the beta header `managed-agents-2026-04-01`.